A museum kiosk answers visitor questions using a long exhibit guide sent as Claude's system prompt. The guide is already marked for reuse between requests, but visitors arrive in bursts with quiet stretches between them. The developer considered sending dummy requests on a timer to keep the stored copy alive.

Prompt caching on the Claude API offers a 1-hour TTL (time to live, the lifetime of a cache entry). In the Anthropic PHP SDK it is requested by adding `'ttl' => '1h'` to the block's `cacheControl` marker, next to `'type' => 'ephemeral'`:

```php
$message = $client->messages->create(
    model: 'claude-opus-5-6',
    maxTokens: 16000,
    system: [
        [
            'type' => 'text',
            'text' => $exhibitGuide,
            'cacheControl' => ['type' => 'ephemeral', 'ttl' => '1h'],
        ],
    ],
    messages: [['role' => 'user', 'content' => $visitorQuestion]],
);
```

The hour-long lifetime comes from that one key, and the rest of the call stays the same.